To keep a record of exact behavior changes across upgrades of the Zoom macOS Meeting SDK, developers should maintain local upgrade notes, because the changelog inside the SDK package relies on external links. Both the observation and the advice appear in the contradiction and drift notes of the macOS versioning and compatibility reference, which belongs to the partner-built Zoom plugin for Claude.